Claude Code keys, the per-user API keys minted in a Claude Platform organization's Claude Code workspace at sign-in, depend on their owner's membership. Remove the owner from that workspace or from the organization and the key stops working, which is not the case for a workspace key. Archiving the Claude Code workspace reaches further than one person: it disables Claude Code sign-in through Console billing for the whole organization.